An IT administrator at a small software firm gets a request from the growth team: they want Claude to work with the company's LinkedIn and Google Ads accounts. Before agreeing, he wants to know what links Claude to those accounts and which address that link uses.

The team is asking for the PaidSync plugin from the Claude marketplace. It brings its own connector, the component that links Claude to an outside service, so the link arrives with the plugin. The marketplace page shows it as the Paidsync connector, and it connects to:

```
mcp.paidsync.ai
```

Through that connector Claude reaches the user's ad accounts, such as Google Ads, Meta, LinkedIn, TikTok and Microsoft Advertising, along with GA4, Tag Manager, Search Console and Merchant Center.